A backend, in a computer use program built on the computer toolset, is the developer's own wrapper around whatever controls the desktop, such as a VNC client or xdotool. It is not part of the SDK. The computer toolset is a beta class in Anthropic's Python SDK (1.12.0 or later) and TypeScript SDK, and each action method in a subclass can be one line that hands the work to the backend. A minimal VNC example in Python and TypeScript is a good place to start, but it isn't meant for production.